Keeping fast responses after a migration from Claude Opus 5.5 to Claude Fable 5.2 depends on where the requests run. In Claude in Microsoft Foundry, for deployments hosted on Anthropic, fast mode has its own model ID, so requests go to a `claude-fable-5-2-fast` deployment with no `speed` setting. In Claude Managed Agents, and anywhere fast mode isn't listed for the target model, the setting has to come out. On the remaining platforms and hosting options that do list it, Messages API requests continue to carry `speed: "fast"`.